**Q: If I clear tool results from my Claude agent's context, won't it lose track of the fact that it ever called those tools?**

No. Tool-result clearing drops old tool results but keeps the record that each call happened. What leaves the window is the output, and the strategy is aimed at results that are re-fetchable, meaning they can be retrieved again, like a file read or an API response.

The strategy exists because tool use itself creates bloat. As an agent pulls in tools and calls them, the results pile up, and deciding how much of that output to keep becomes an increasingly important part of managing context. In Anthropic's API, tool-result clearing is part of the first-party context editing feature.